**I tried passing a plain string to get previews from a Managed Agents stream in Python. What type does the argument take?**

A list. The Python SDK maps the `event_deltas[]` query parameter of Claude Managed Agents to a keyword argument named `event_deltas`, without brackets, holding one entry per event type to preview. For assistant text on the session stream, the call lives under the beta namespace:

```python
stream = client.beta.sessions.events.stream(
    session_id=session.id,
    event_deltas=["agent.message"],
)
```

That connection then receives live previews: an `event_start` announcing the message and `event_delta` events with incremental text, ahead of the complete buffered `agent.message`. The only other accepted entry is `"agent.thinking"`, and anything else produces a 400. The argument affects just the stream that this call opens.